Company Overview and Strategic Priorities, sections 2 and 3 of the Sales/BD template in the S&P Global plugin's tear-sheet skill, should take about 40-50% of the page, according to the template's formatting notes. The Financial Snapshot, a single compact table, gets secondary prominence. Claude is told to keep it visually compact, small and clean in this briefing for sales and business development teams.